A screenwriting tool shows writers a meter of how much context their session occupies. Once the conversation has been automatically summarized, the developer needs a number for how large the context is now, and has been guessing from character counts.

The Claude Messages API reports it. With threshold compaction (beta, header `compact-2026-01-12`), which replaces older context with a summary at a token trigger, the response has a `usage.iterations` array listing each sampling iteration. The token counts in the last entry reflect the effective context size after compaction.

Take a response whose `compaction` entry shows 180,000 input tokens and whose closing `message` entry shows 23,000 input and 1,000 output tokens. The meter should draw on that closing entry. Summing all entries answers a different question, namely the total tokens consumed and billed for the request.